**`policy`: the marking type for customers who meet approved criteria**

`policy` identifies end customers (your own customers) who meet zero data retention (ZDR) eligibility criteria that Anthropic approved for your company in writing. On Claude Platform, you apply those criteria to every end customer and record the criteria, the date and the result. Those who pass are marked with the type `policy`. Those who don't are also checked against Anthropic's eligibility list. A direct agreement with you is required either way, and the check covers certain models.